**Two regex errors for a strict tool's `pattern`**

`Unsupported regex feature in pattern field: ...` is a Claude API error for strict tools, those defined with `strict: true`. It says that `pattern` uses a regex feature strict mode can't compile, such as a backreference, a word boundary, or a large `{n,m}` range, and the pattern must be simplified. `Invalid regex in pattern field: ...` instead says that `pattern` contains a lookahead, a lookbehind, or a syntax error; remove the lookahead or lookbehind and fix the syntax. In both messages, `...` stands for text that varies.